A lab that prefers to pay yearly would be billed $180 for each Premium seat and $0 for each Standard seat at the promotional rate. Its group can hold anywhere from 1 to 25 seats, and a larger team is directed to get in touch with Anthropic. Those seat limits and annual prices apply to the Claude Team plan for scientists, which Anthropic offers to verified academic and nonprofit research groups.